# Troubleshooting: tracing Cowork, project and meeting changes through the Compliance API

When members report that a feature works differently than before, the Compliance API's `GET /v1/compliance/activities` can show whether an organization setting changed. Find `ClaudeOrganizationSettingsUpdated` activities, open the `updates` array, and compare `previous_value` with `current_value` for the `type` named below. A page of results can hold fewer than `limit` activities while `has_more` is `true`, so keep paging until it is `false`.

**New tasks no longer start in "Automatically approve" mode.** Check `cowork_auto_mode_by_default_enabled`, the entry for "Start new tasks in 'Automatically approve' mode". With that setting off, new tasks don't start in the mode by default. With it on, or not set, Anthropic's default applies, so an on value alone doesn't prove which mode a task starts in.

**A member can't use or share a page that Cowork saved on their computer.** Check `cowork_live_artifacts_enabled`. It reports changes to "Live Artifacts in Cowork", the setting that governs using and sharing those pages.

**A member can't work in a project that Claude coordinates.** Check `coordinated_projects_enabled`, which follows the "Project coordinator" setting. The projects it covers are those with `is_coordinated` set to true.

**A member can't add Claude to any meeting.** Check `claude_meetings_enabled`, the entry for the Claude Meetings setting that lets members add Claude to their meetings.

**Claude joins internal meetings but not one with outside attendees.** Check `claude_meetings_external_guests_enabled`. It has its own setting, which lets Claude join meetings that include people from outside the organization.